A procurement manager opens a spreadsheet that says one employee spent $41,280 on Claude. The developer who built the import also mentions that adding up the column glued text together instead of summing it.

Both problems come from misreading the legacy Get Per-User Cost endpoint, `GET /v1/organizations/analytics/user_cost_report`, available on Claude Enterprise with a `read:analytics` API key. It returns money as decimal strings in fractional cents, not as JSON numbers and not as dollars:

```json
{
  "amount": "41280.000000",
  "currency": "USD",
  "list_amount": "51600.000000"
}
```

Here `amount` is the post-discount, pre-credit cost, which works out to $412.80. The `list_amount` field is the pre-discount list price, $516.00. The developer should parse each string as a decimal and divide by 100 to get dollars; `currency` is currently always `"USD"`. New integrations should use `GET /v1/organizations/analytics/cost` in the Usage and Cost Analytics API.